**New to the Claude API and writing Rust. Where's the helper that runs my tools automatically, like the Python one?**

There isn't one in Rust. The tool runner is a beta SDK feature that executes tools when Claude calls them, handles the request/response cycle, and tracks conversation state. It ships in the Python, TypeScript, C#, Go, Java, PHP, and Ruby SDKs, but the Rust SDK doesn't include it.

In Rust, write the manual tool-use loop, in which your own code handles the tool calls, the tool results, and the conversation history. Developers in other languages pick that same manual loop when they need human-in-the-loop approval, custom logging, or conditional execution.